One agent definition can serve many end users in Claude Managed Agents (beta), because each user's credentials are attached when a session starts. You keep a user's third-party credentials in a vault and list that vault's ID while creating the session. This Python example starts a Slack digest session with the vault held in `vault`:

```python
session = client.beta.sessions.create(
    agent=agent.id,
    environment_id=environment.id,
    vault_ids=[vault.id],
    title="Alice's Slack digest",
)
```

The parameter that carries the IDs is `vault_ids`. Go developers write it as `VaultIDs`, C# developers as `VaultIds`, PHP developers as `vaultIDs` and Java developers as `vaultIds`.